**Core Maintainer responsibilities (SEP-2148)**

Core Maintainers carry project-wide duties in the Model Context Protocol (MCP) under SEP-2148, the MCP Contributor Ladder created on 2026-01-15 and now Final. They exercise final technical decision authority on contested or cross-cutting issues and act as stewards of the project vision and design principles. They make governance and policy decisions, represent MCP externally, and attend to succession planning and community health. They must also ensure restraint and sustainability in how the protocol evolves, and they participate in Core Maintainer meetings and Core Maintainer meetups.